**Progressive disclosure for Claude API agents**

Progressive disclosure is an input token management strategy for agents built on the Claude API. The model receives only essential context upfront, and everything else stays within reach in case it turns out to matter. It resembles briefing a colleague with just enough information for the decision at hand. The strategy addresses a different cost than prompt caching does: caching makes repeated tokens cheap, whereas progressive disclosure keeps unneeded tokens from being sent at all.